**Can a developer's own settings cancel a company-wide check?**

Tomasz administers developer tooling at a logistics firm. He has deployed a script that Claude Code runs automatically for everyone, and he worries that an engineer who writes automation for the same moment in a personal file will overwrite his. Later, he also decides that only his approved scripts should run.

Overwriting does not happen. In Claude Code, hooks (handlers that run at lifecycle events such as `PreToolUse`) merge across settings levels. User, project, and local settings add their own hook entries, and the managed ones remain in place.

For the second goal, Tomasz turns on `allowManagedHooksOnly` in managed settings. This administrator setting blocks user, project, and local hooks. How it treats plugin hooks, and what else it restricts, is a separate matter that he should check before rolling it out.